**Claude Science desktop app: closure**

The Claude Science desktop app was a standalone Anthropic application, and it has closed. Claude Science is now in Claude instead of running as a separate desktop app. Access to the standalone app ended on December 16, 2026, with a later date of January 8, 2027 for Enterprise. The end of access doesn't delete saved work, and users can add that work to Claude at claude.ai/move-claude-science.